A resource name seen in a general Claude Managed Agents guide may not match what the SDK client uses on Amazon Bedrock (beta), and the Amazon Bedrock name is the correct one there. The SDK supports three resources on that platform. In Python, agents are at `client.beta.agents`, sessions at `client.beta.sessions` and memory stores at `client.beta.memory_stores`. TypeScript writes the last one in camel case:

```typescript
client.beta.memoryStores
```